Elena values companies for a long-only fund and is scanning a model of an acquisitive logistics firm. She is looking for two things: what it spends on equipment and takeovers, and where its spare cash figure is reported.

Both appear in the middle of the cash flow statement template in the initiating-coverage skill (Task 2, Step 5), which is part of the equity-research plugin in Anthropic's financial-services repository:

```
INVESTING ACTIVITIES
Capital Expenditures
Acquisitions
Other investing

Cash from Investing

FREE CASH FLOW
  FCF Margin %

FINANCING ACTIVITIES
```

Investing activities consist of capital expenditures, acquisitions and other investing, with Cash from Investing as the subtotal. Free Cash Flow (FCF) comes directly after that subtotal, together with an FCF margin % row, and before financing activities begin. Elena therefore finds FCF between the investing and financing blocks, not at the foot of the statement.